Replacing text in a file takes three pieces of information: which file, the existing text and the replacement. Claude sends them as `path`, `old_str` and `new_str`. Looking at a file or directory calls for its location, also sent as `path`. In a Python handler for Claude 4 and later models, the values go to the developer's implementation, here named `text_editor_tool`:

```python
text_editor_tool.view(path)
text_editor_tool.str_replace(path, old_str, new_str)
```

These are the inputs of the `view` and `str_replace` commands in Claude's Text Editor Tool.